**Trying a beta variant without editing the policy**

A team on Claude Platform on AWS already holds `aws-external-anthropic:CreateInference` and wants to call a beta variant of `POST /v1/messages`. Its IAM policy can stay as it is. Beta variants need no action of their own, because the action mapped to a route extends to requests for that route carrying the `anthropic-beta` header. The rule holds for each IAM action on the platform.